**Two tag styles for descriptions in one struct: a typo?**

*Reading a Go struct used as a Claude tool input. One field has `description=` inside `jsonschema:`, and another has a separate `jsonschema_description:` tag. Should I fix one?*

Leave both as they are, since the Claude Go SDK's tool runner (beta) accepts a parameter description in either place. You can write it inline as `description=...` among the entries of the `jsonschema:` tag, or give it a tag of its own named `jsonschema_description`. The documented examples use both forms:

```go
A        int    `json:"a" jsonschema:"required,description=First number"`
Location string `json:"location" jsonschema:"required" jsonschema_description:"The city and state, for example, San Francisco, CA"`
```

On `A` the description is inline. On `Location`, the `jsonschema:` tag holds only `required`, and the text sits in the separate tag.